A travel-booking agent on Claude Managed Agents uses one partner key against two hosts, a search host and a booking host. The developer has listed both on the vault credential and assumes that this list also settles where in each request the key may appear.

It doesn't. An `environment_variable` credential, whose placeholder is replaced by the real secret as requests leave the sandbox, has two independent controls inside `auth` (hostnames here are examples):

```json
"networking": {
  "type": "limited",
  "allowed_hosts": ["search.partner.example", "book.partner.example"]
},
"injection_location": { "header": true, "body": false }
```

`networking.allowed_hosts` scopes which hosts a substituted request can target. `injection_location` scopes which parts of the request receive the secret, and it applies across all of those hosts. With the settings above, both hosts get the key in headers and neither gets it in bodies. Setting `body` to `true` because the booking host needs it enables body substitution for the search host as well.